The root-cause-capa skill in Anthropic's Claude for Manufacturing plugin tells Claude to write each candidate cause as a chain of steps, each with its own evidence, instead of a label. Its illustrative candidate, material hardness above nominal, reads:

`LOT-77219 hardness 232 HB against 187–217 HB required` → `tool wear accelerated across the run` → `true position drifted out at OP30`

Every link can be tested separately, and a link lacking evidence shows where the reasoning is weak. A one-word cause would conceal that gap.